"Memory & context management with Claude" is a recipe in the Claude Cookbook (platform.claude.com/cookbook), written by Alex Notov and dated May 2025. It shows how to build AI agents that have persistent memory. Two Claude features do the work in this recipe: the memory tool and context editing. The Cookbook files it under the Tools and Agent Patterns tags.